An IT administrator at a community college gets reports that signing in through the Zoom Virtual Agent on one of the college's subdomains fails, and the failure points to a subdomain connection issue. He wants to know where to look first.

The "Common Drift and Breaks" troubleshooting page in the Zoom plugin, which lives under `partner-built/zoom-plugin` in Anthropic's knowledge-work-plugins repository, has an entry called "Subdomain/Login Failures" for this symptom. Its fix sends him to Virtual Agent preferences, where two things need verifying. One is the subdomain allowlist, the list of subdomains that are permitted. The other is the environment settings.

He opens Virtual Agent preferences, checks that the allowlist covers the subdomain where logins are failing, and then reviews the environment settings in the same place.